Pedro Rubio, Founder and CEO of Blackfyre GovCon in Washington, D.C., told Anthropic during the first leg of the Claude SMB Tour: "What used to take me 120 hours now takes me five minutes." Cara Roellgen, Director of Strategy and Innovation at KBSO Consulting in Carmel, Indiana, also spoke on that leg. She called Claude an equalizer for small businesses and said her 40-person firm can now do work as big as a 100- or 200-person firm.